A wedding photographer, Lena, receives a friendly note from a couple in her area asking about exactly the package she sells. They give no deadline and show no hurry. She wonders whether a message like this should pull her out of an editing session.

Under the speed-to-lead skill in Anthropic's Small Business plugin, the note is Qualified. That bucket is for an inquiry that fits the owner's profile with no time pressure, and its action is "reply and book." The skill calls it "The default for most good inquiries." Urgency separates it from the Hot bucket, which is routed to a human now: a Hot inquiry fits the profile and also shows signs such as explicit timing or a named budget. Lena's couple shows only the fit, so the skill has Claude work toward a reply and a booking. As with every skill in the plugin, nothing sends without Lena's say-so.